**Cleanup checklist: before you remove agents, environments or vaults**

Tidying up old resources in Claude Managed Agents (beta, `managed-agents-2026-04-01`) can halt scheduled deployments, the objects that launch an agent session on a recurring cron schedule. Check each removal against the deployments that refer to the resource.

| Resource change | Effect on a deployment that depends on it | Recoverable? |
|---|---|---|
| Environment archived | Trigger records a failed run with `environment_archived_error` and pauses the deployment | Yes |
| Vault archived | Failed run with `vault_archived_error`, deployment paused | Yes |
| Vault missing | Failed run with `vault_not_found_error`, deployment paused | Yes |
| Subagent of the agent archived | Next trigger records `agent_archived_error` and pauses the deployment | Yes |
| The deployment's own agent archived | Deployment archived in the same operation, no run recorded | No |
| The deployment's own agent deleted | Next scheduled trigger notices the missing agent and archives the deployment, no run recorded | No |

- [ ] For an environment or vault that was removed by mistake, fix the resource or update the deployment to use another one. Unpause after that.
- [ ] Treat the last two rows with the most care. Both end with an archived deployment and no further sessions. They differ in timing: archiving the agent acts at once, while deleting it leaves the deployment unarchived until the schedule next fires.
- [ ] When a job only needs to stop for a while, leave its agent alone and call `client.beta.deployments.pause(id)` in the Python SDK. `client.beta.deployments.unpause(id)` reverses it.
- [ ] Keep `client.beta.deployments.archive(id)` (raw HTTP `POST /v1/deployments/{deployment_id}/archive`) for jobs that are finished for good. It ends the schedule, and the deployment accepts no modifications afterward.